**From unattributed Bedrock traffic to per-customer attribution**

A tutoring service calls Claude through Amazon Bedrock from two AWS accounts and wants each request tied to the customer behind it. It begins outside Bedrock, creating a record for each customer in a Claude API organization (it could have used Claude Platform on AWS instead). Both AWS accounts then get linked to that same organization, since both will send IDs. Finally, the code adds the customer's ID to the body of each request that supports it. These steps make up user profile setup for Bedrock.